Not every linked organization is reached when an admin accepts the zero data retention (ZDR) terms once on behalf of a company serving Claude to its customers. The admin does the accepting in an organization on the Claude API, and coverage spreads across links made in Anthropic's Verification Portal to organizations whose setting is **Customer use**. One category is left out even when it's linked and has that setting: organizations that are HIPAA-ready.